A corporate lawyer who needs to see the blockers to close and the critical path can run `/corporate-legal:closing-checklist` from the corporate-legal plugin in Anthropic's Claude for Legal. After closing, integration and consents are tracked by `/corporate-legal:integration-management`. A board or committee consent in house format is drafted, for attorney review, by `/corporate-legal:written-consent`, while compliance for entities in multiple jurisdictions is followed with `/corporate-legal:entity-compliance`.